**The overnight upgrade failed and left nothing to read**

A scuba shop scheduled an upgrade of its dive-trip booking agent to run unattended. By morning it had failed, and the log of the database step couldn't be found.

On Kubernetes, self-hosted Claude Managed Agents runs its migration, the schema change before server startup, as a Job. The log can vanish once that Job stops retrying. During upgrades and rollbacks alike, the time to read it is while `helm upgrade` is still waiting.

For this failed upgrade, run `helm upgrade` again (the migration is safe to repeat) and print the log during the wait:

```bash
server=$(kubectl -n cma-server get deployment -l anthropic.com/role=server -o jsonpath='{.items[*].metadata.name}')
kubectl -n cma-server logs job/$server-migrate
```

If Helm hung or timed out, check the Job's status before rerunning, because it may still be working.